**Manual extended thinking blocks `tool_choice`. Can one reminder message work for all my executors?**

*I run both Haiku and Opus models as executors with the advisor tool.*

Prompting is the right fallback when the advisor tool (beta, Messages API) can't be forced, but the method depends on the executor, the model doing the task.

Non-Opus executors get the mid-conversation nudge, a short extra user message reminding the model that it hasn't consulted the advisor yet. In Anthropic's testing it raised Claude Haiku 4.5 pass rates by roughly 7 percentage points. Opus executors should not be nudged, and they have a separate prompting approach for increasing advisor calls.

A prompt, unlike forcing, guarantees nothing. Measure how often each executor really calls, for example by counting `server_tool_use` blocks with `name: "advisor"`.